To return text to Claude from a tool written with the Anthropic Go SDK, wrap the string in an `anthropic.BetaTextBlockParam`, set a pointer to it as `OfText`, and pair the result with a `nil` error:

```go
return anthropic.BetaToolResultBlockParamContentUnion{
	OfText: &anthropic.BetaTextBlockParam{Text: "72°F, sunny"},
}, nil
```

That statement belongs in a function with the signature below, where `GetWeatherInput` stands for the struct that holds the tool's input:

```go
func(ctx context.Context, input GetWeatherInput) (anthropic.BetaToolResultBlockParamContentUnion, error)
```

A function of this shape is the handler that the `toolrunner` constructors combine with a tool definition to form a `BetaTool`.